**Were all three Skills Cookbook notebooks finished when its Claude Code guide described the project?**

No, only the first was described as done. According to the project notes in `skills/CLAUDE.md`, the guide for the Skills Cookbook in anthropics/claude-cookbooks, Notebook 1 was complete and tested, with file downloads working. Notebook 2, Financial Applications, was the next priority, and Notebook 3, Custom Skills Development, was planned to follow Notebook 2.

The guide's directory listing agreed with this. It showed `01_skills_introduction.ipynb` without a marker and labeled both `02_skills_financial_applications.ipynb` and `03_skills_custom_development.ipynb` as WIP.